Removing your team's workspace from an OpenTelemetry destination, or adding it, doesn't always require the organization's admin role in the Claude Console. Holding both the organization's developer role and Workspace Admin in that workspace is enough when the destination's coverage is **Selected**. This route is unavailable on Claude Platform on AWS, where IAM policy controls the change because no Workspace Admin role exists. Elsewhere, filter the OpenTelemetry settings page to your workspace and use the row's **More actions** menu.